Three values make up a basic Claude request in C#: which model to call, a maximum token count, and the conversation so far. The Anthropic C# SDK collects them in one object from the `Anthropic.Models.Messages` namespace, here for Claude Opus 5.6:

```csharp
using Anthropic.Models.Messages;

var parameters = new MessageCreateParams
{
    Model = "claude-opus-5-6",
    MaxTokens = 16000,
    Messages = [new UserMessageParam { Content = "What is the capital of France?" }]
};
var response = await client.Messages.Create(parameters);

foreach (var text in response.Content.Select(b => b.Value).OfType<TextBlock>())
{
    Console.WriteLine(text.Text);
}
```

The object is `MessageCreateParams`, and the awaited method that sends it is `client.Messages.Create`.